Military and Veteran Family Assistant, a connector in the Claude marketplace that lists programs for military and veteran families, is free and needs no sign-in. It only looks things up. Its listing also makes clear what the connector is not, stating: "It is not the VA or the military."